Good instructions cannot make up for absent resources in Claude Managed Agents. An agent told to query an MCP server that has no vault credential, or to call a host it cannot reach, learns of the problem only once the run is under way, and the session then flails and gives up. Missing tools, data mounts and context end the same way. The remedy comes before session creation: match each action to a configured tool or MCP server, each MCP server to a vault credential, and each file or host to a mount or reachable address. This check is called reconciling resources.